Anthropic's case study on Duvo, a startup that builds operations agents on Claude, explains why traditional automation stalls on enterprise operations work. The work spans systems that don't connect, and no two companies use the same stack. There are no clean APIs, the IT backlog is years long, and every exception requires judgment. Marek Paris, Duvo's co-founder and CPTO, put it this way: "The reason no one has automated these processes before is that the work crosses too many systems."